Publication of the Anthropic SDK for Java to Maven Central should happen automatically under one condition, and a manual release may be wanted when that condition is not met. The CONTRIBUTING.md of the anthropics/anthropic-sdk-java repository states what it is: the changes have to be made to the repository through the automated release PR pipeline.